More than 3,300 brand SVG icons are available without any network call or API key through a single npm package, by the account of the funding-digest skill in S&P Global's partner-built plugin (anthropics/financial-services). The skill produces its logos as PNG files, so it pairs that package with `sharp` for SVG-to-PNG conversion and has Claude install both with one command:

```bash
npm install simple-icons sharp
```

The offline icon package named first in that command is `simple-icons`.